**Q: So we've got our managed MCP servers all set up in Claude Desktop on 3P. Now the engineers want them in Code. Do I have to configure and authenticate each server again for Claude Code?**

No second setup is needed. The `managedMcpServers` key makes the same managed MCP servers available in Code sessions. The Claude Desktop app takes care of connecting to each server and authenticating with it, and the Code session sees only the list of tools that results. Because `managedMcpServers` is an always-applied key in Claude Desktop on 3P, it takes effect on every Code session, and neither user-level Claude Code settings nor a separately deployed `managed-settings.json` can override it.